When the cost of writing a demand draft, or of another workflow, creeps up from one week to the next, Claude-built dashboards raise a flag. Anthropic's customer case study gives this as an instance of a legal AI company turning its own tooling on itself, beyond engineering. The people relying on the dashboards are the finance team at Eve Legal, which makes a platform for plaintiff law firms.